Claude for Excel is a sidebar in Microsoft Excel for analyzing, understanding and modifying spreadsheets through conversation. In a complex multi-tab workbook, it explains how formulas and calculation flows work across sheets. It updates assumptions or inputs throughout a model while preserving formula dependencies. It traces errors such as #REF!, #VALUE! or circular references to their source and suggests fixes. Claude for Excel also creates new spreadsheets, populates existing templates with proper formula structure, and builds pivot tables or charts.